**Q: I like a tidy workspace. Now that my project is in Claude, is it harmless to delete the leftover copy in standalone Claude Design?**

The artifact in Claude isn't affected, but the deletion isn't harmless. As the project's owner you can delete the read-only copy, and doing so also deletes everyone's chats and comments in it, plus any files that didn't move. It can't be undone, and you can't move the project to Claude again later.

Chats and comments never move to Claude and aren't included in downloads, so save what you need from them first. To keep files that didn't move, download the copy's .zip, which holds every file in the project.